**When should an agent raise effort and add a tool?**

An issue-triage agent starts at low effort, then needs default effort and one more tool, and both changes break the prompt cache. Anthropic priced the timing on Claude Sonnet 5 on August 24, 2026, using the 5-minute cache, list prices, and five sessions per arm. Changing mid-session averaged $0.95 USD. A baseline with default effort throughout and no changes averaged $0.81 USD, though it lacked the cheap low-effort requests. The lowest figure, $0.75 USD, came from making both changes on the first request after the first compaction.